**`admin` and `developer` values of `aws-external-anthropic:Capability`**

`admin` and `developer` are the values of `aws-external-anthropic:Capability`, which an IAM statement's condition uses to limit the Claude Console role that a principal can select on Claude Platform on AWS. Attach the condition to the statement that allows `aws-external-anthropic:AssumeConsole`, the permission for Console sign-in, and make that the only statement allowing it. The limit is lost otherwise: any other statement that allows the action, including one that allows `aws-external-anthropic:*`, allows both roles.